**Q: I've got my PDF as a base64 string already. What exact fields does the content block need so the Claude API treats it as a PDF?**

Use a document block with a nested `source` object. In Python, with your encoded PDF stored in `base64_string`:

```python
{
    "type": "document",
    "source": {
        "type": "base64",
        "media_type": "application/pdf",
        "data": base64_string
    }
}
```

Two fields are named `type`, and they take different values. The outer one is `"document"` and identifies the kind of content block. The one inside `source` is `"base64"` and describes how the file is encoded. `media_type` is set to `"application/pdf"`, and `data` holds the encoded string. The block goes in the `content` list of a Claude API message.